When it comes to signing documents electronically, the Legal Productivity Plugin in Anthropic's knowledge-work-plugins repository names two products. Adobe Sign is listed under other options, and DocuSign is the one whose MCP server is included. Plugin files describe workflows by category instead of naming either product, so the signing tool appears in them as `~~e-signature`.